A scientist with roughly 3 hours available and an interest in bringing AI into research in a fluent, structured way can take a 40-lesson program on Claude Academy. Finishing those lessons earns no badge of completion. The program, which is in beta, is titled AI Fluency for Scientists.